After rebuilding her runner image with three tool servers, Ingrid, a developer-experience lead, hears that one of them doesn't seem to work. She needs to know whether it got into sessions at all and, if it didn't, why.

Her team runs a Claude Code self-hosted environment, the public beta on Team and Enterprise plans where a runner you deploy executes cloud sessions. The direct test is to start a session on the environment and ask Claude to list its MCP tools. That shows which servers arrived.

For a missing one, she reads the runner's startup logs. At startup the runner captures the `mcpServers` key from the host's `.claude.json`. Any captured entry whose `type` it doesn't recognize gets dropped, and the runner logs a startup warning for it. If Ingrid finds that warning, she corrects the entry and restarts the runner, which reads host config only once.